**What is Autosheet? I saw it while browsing Claude plugins.**

Autosheet is a plugin in the Claude marketplace, and its listing gives it the tagline "Agent for Google Sheets work". Once it is added to Claude, it lets Claude run a specialized spreadsheet agent directly in Google Sheets. In practice Claude hands a spreadsheet job to that agent, which operates on the Google Sheet itself and returns the result. The plugin is built by Talarian, and the person using it describes the job in plain language and supplies the URL or ID of the spreadsheet to be worked on.